Ramp, which uses Claude Code (Anthropic's command line tool for agentic coding) across hundreds of services, had three results listed in Anthropic's article "Fix software bugs faster with Claude," dated October 28, 2025. The article reports more than 1 million lines of AI-suggested code in 30 days. It also gives an 80% reduction in incident triage time and 50% weekly active usage across Ramp's engineering teams.